**Q: I installed the Zoom plugin for Claude and it comes with MCP servers. When should I actually reach for the Zoom MCP server?**

Use it for looking things up after a meeting has happened. The partner-built Zoom plugin, kept in Anthropic's knowledge-work-plugins GitHub repository, includes a skill called zoom-mcp, and that skill's transcript-retrieval example names three goals that call for the Zoom MCP server:

- searching meeting content
- retrieving meeting-linked assets
- fetching recording-oriented resources after a meeting

A request such as "find the meeting where we discussed the Q4 budget" fits the first goal. Asking for the documents or whiteboard links tied to that meeting fits the second, and asking for its transcript timeline or playback URL fits the third.